Shipping a TypeScript Agent SDK app as one file for macOS on Apple Silicon, compiled with `bun build --compile`, takes three imports, because the SDK can't otherwise resolve its bundled Claude Code binary there:

```typescript
import binPath from "@anthropic-ai/claude-agent-sdk-darwin-arm64/claude" with { type: "file" };
import { extractFromBunfs } from "@anthropic-ai/claude-agent-sdk/extract";
import { query } from "@anthropic-ai/claude-agent-sdk";

const cliPath = extractFromBunfs(binPath);

for await (const message of query({
  prompt: "Hello",
  options: { pathToClaudeCodeExecutable: cliPath },
})) {
  console.log(message);
}
```

The `with { type: "file" }` attribute embeds the binary from the `darwin-arm64` platform package. The value that finally reaches `pathToClaudeCodeExecutable` is the real path returned by `extractFromBunfs()`.